Embeds are SDKs that let a Zoom General App place Zoom functionality inside the developer's own app. Three are listed in the App Types reference of the partner-built Zoom plugin for Claude. The Meeting SDK embeds Zoom meetings, the Contact Center SDK embeds Contact Center, and the Phone SDK embeds Phone functionality. General App is the modular one among Zoom Marketplace's app types.